A poller that was switched off for six weeks cannot resume the Claude Compliance API's remote (cloud-run) session list from its last timestamp. On `GET /v1/compliance/apps/sessions/remote`, a first-page `updated_at.gte` or `updated_at.gt` more than 30 days in the past is rejected with a 400 `invalid_request_error` when the request uses `order_by=updated_at`. Older sessions are read through the default ordering instead, which is `order_by=created_at`; `updated_at` filters are not accepted in that order.